The **Connectors** tab, under **Advanced settings** in the **New scheduled task** dialog, is where you review the MCP connectors for a Claude Code cloud scheduled task. All of your connected MCP connectors are included by default. Claude can use any included connector during a run, and that use covers writes. Remove the ones the task doesn't need. Cloud scheduled tasks, formerly routines, are in research preview in Claude Code.